Inference hooks are a feature for Claude Enterprise organizations that routes governed prompts and tool calls to an AI security server before Claude acts on them. That server is an HTTPS service operated by the organization or by its security vendor, and it returns an allow or deny verdict. In beta, it can also receive details of some uploaded files. When the verdict is deny, the request never reaches the model. Developers build the AI security server, while security and compliance teams rely on the feature to enforce data policies inline.